`message_start` opens every streamed Claude Messages API response and holds a `Message` object whose `content` is empty. The content blocks come next, each one delivered as a `content_block_start` event, any number of `content_block_delta` events, and a `content_block_stop` event. After the blocks, one or more `message_delta` events report top-level changes to the final `Message`. A single `message_stop` event is the last step of this fixed sequence.